A morning view of how each line, cell and product performed against plan is available through one skill in Claude for Manufacturing, the manufacturing plugin on claude.com. The same report breaks overall equipment effectiveness (OEE) out into availability, performance and quality, and ranks the downtime log in more than one way, with minutes as one ranking. This skill is daily-production-report.